**Choosing which image a zoom call applies to**

With several images in a conversation, a zoom call from Claude has to be matched to one of them, and the first image (0) is used when the call does not say. The Claude Cookbook's hand-written Python loop answers an index N outside the list with the text result `Error: image_index N is out of range`. Otherwise it passes the original image, the size of the pre-resized view, and the remaining arguments to the crop-and-magnify handler:

```python
handle_zoom(originals[image_index], views[image_index].size, **inputs)
```

The selector is the optional `image_index` argument, popped from the dict of arguments that arrives in `block.input`.